Three groups of APIs share a single credential type in a Claude Enterprise organization: the Admin API, the Compliance API, and the remaining APIs named on the Enterprise Admin API key scopes page. A script that lists members and a job that reads activity records therefore authenticate with the same kind of key, each carrying the scopes its calls need. That credential is the Enterprise Admin API key.